"Effort multiplier" describes how Claude Code works best. The idea is that the quality of Claude's results grows with what you put in: the more context and structure you provide, the better the outcome. Context can mean asking Claude to read relevant files first, and structure can mean asking for a plan before any code is written.